The `sequence-load` skill, invoked as `/apollo:sequence-load`, belongs to the partner-built Apollo plugin for Claude Code and Cowork, which is published in Anthropic's GitHub repository anthropics/knowledge-work-plugins. It finds leads that match the user's criteria and bulk-adds them to an Apollo.io outreach sequence. Enrichment, contact creation, deduplication and enrollment all happen in one flow. The skill's description field reads:

```yaml
name: sequence-load
description: "Find leads matching criteria and bulk-add them to an Apollo outreach sequence. Handles enrichment, contact creation, deduplication, and enrollment in one flow."
```